**Q: My mental model is "session goes idle, then I run whatever custom tools are pending." Does that hold when a Claude Managed Agents agent starts a workflow run?**

It isn't reliable there. A workflow run executes a program that runs agents in separate session threads, and one of those threads can wait on your client while the session stays `running`. In the Managed Agents beta, the idle with `requires_action` comes when no thread is working and a thread waits on you. A client that holds off for that idle leaves the waiting thread unanswered while others work.

Respond to each `agent.custom_tool_use` event when it arrives on the stream, whatever the session's status. Check its `evaluated_permission` first, and run only allowed calls.